A paralegal named Tomás notices that two of his chats this morning were handled by different Claude models, even though he never touched the picker. He wonders what decided it.

His firm's admin had enabled Auto, the model router that Anthropic released in beta for Claude Enterprise on December 14, 2026. With Auto selected, Claude reads the opening message of every new chat and makes two choices from it: which model to use, out of Claude Haiku 5.5, Sonnet 5.5 and Opus 5.5, and which effort level to run it at. Because the decision rests on that first message, a chat that opens by asking for a grammar fix and a chat that opens by asking for a strategic plan can land on different models. Tomás can still change the model himself to any other one available to him.